# How to put the cookbook research agent on Modal

Anthropic's claude-cookbooks repository includes a hosted version of its research agent that runs on Modal. Getting it online takes three steps: prepare the Modal account, run the deploy script, and send a request.

**1. Prepare Modal.** Install the package, authenticate, and store the Anthropic API key.

```bash
pip install modal
modal setup            # opens a browser to authenticate
modal secret create anthropic ANTHROPIC_API_KEY="$ANTHROPIC_API_KEY"
```

The last command creates a Modal secret named `anthropic` that holds the key.

**2. Deploy from the right directory.** The script is run from `claude_agent_sdk/`.

```bash
cd claude_agent_sdk/
python hosting/modal/modal_app.py
```

The image is built remotely on Modal from the Dockerfile, and the build context is `claude_agent_sdk/`, exactly as in a local build. The script then starts a sandbox running `serve` and prints a tunnel URL, the address at which the agent can be reached.

**3. Copy both printed values.** The output contains a `url:` line and a `token:` line. Both are needed, because anyone can reach the tunnel URL. The server therefore demands the token as a bearer token on the messages endpoint and leaves only `/health` open.

**4. Send a prompt.** With the two values in `MODAL_URL` and `MODAL_TOKEN`, post a JSON body containing a `prompt` field to a session.

```bash
curl -N -X POST "$MODAL_URL/sessions/demo-1/messages" \
  -H "Authorization: Bearer $MODAL_TOKEN" \
  -H 'Content-Type: application/json' \
  -d '{"prompt":"What are the latest AI agent trends?"}'
```

Here `demo-1` is the session ID. The reply comes back as a `text/event-stream`.